**Hello! We digitize product manuals, mostly PDFs and photos in several languages, thousands at a time, and we want traces of the calls. Would Anthropic-managed Claude on Google Cloud handle that kind of pipeline?**

The pieces you describe are available on Claude Models on Google Cloud (Anthropic managed). PDF support and vision (images) cover the inputs, multilingual support covers the languages, and batch processing covers the volume. Citations and search results are supported, and so are Agent Skills, both the pre-built ones and custom Skills.

For traces, the offering supports OpenTelemetry, which includes API tracing and SDK tracing. Data residency is available too. None of these features carries a beta label here. Look under **Availability** on each feature's documentation page to see which models support it.